**Do I always have to add a new redirect URI when preparing a Claude Console OAuth app for connector sign-up? Ours is live, and I'd rather not touch it.**

Not always. For sign-up with Claude from a connector (in beta), the app needs a registered redirect URI that points to your authorization server. If one of your registered URIs already does, leave the list alone.

Otherwise, open the app's **Settings** tab, add a redirect URI for the authorization server, and click **Save changes**. Your caution is justified: on a live app, a new redirect URI can start a review, and that review can limit sign-in to test users. People who sign in to your product with Claude through the same app could be affected, so look into how changes to a live app are handled before you save.